**Q: Anything touching the liability cap must land in the deal-breaker tier when I use `/review-contract`, surely?**

Not always. The Negotiation Priority Framework in the `/review-contract` skill, from the Legal plugin in Anthropic's knowledge-work-plugins repository, puts liability cap adjustments within range in Tier 2, "Should-Haves (Strong Preferences)." Uncapped or materially insufficient liability protections are what belong in Tier 1, the deal breakers. Tier 2 covers issues that materially affect risk but leave room to negotiate. Besides in-range cap adjustments, it includes indemnification scope and mutuality, termination flexibility, and audit and compliance rights. The skill's strategy is to win these Tier 2 points by trading away lower-priority Tier 3 items.